**Four wrong assumptions about stripped thinking and the prompt cache**

These corrections apply to Claude API models that keep only the thinking of the turn in progress: Claude Haiku 4.5 and, on platforms that still serve them, Claude Sonnet 4.5, Claude Opus 4.1, Claude Opus 4 and Claude Sonnet 4. A thinking block holds the model's reasoning, and a cache breakpoint marks content for prompt caching.

**"Whatever I put in the request stays in the context."** You may return earlier thinking blocks to Claude Haiku 4.5, and you don't need to remove any yourself. But when the request includes a new user message that isn't a tool result, the Claude API proceeds as if those blocks had never been included.

**"Only some of the old blocks are dropped."** The removal is total. After a tool loop, fresh user text takes out the thinking that came before the `tool_use` and also the thinking that came before the assistant's text answer.

**"The cache survives up to the latest thinking block."** On Claude Haiku 4.5 the miss in the messages runs from the first block that was stripped. If a loop produced one block before a tool call and another before the reply, the block before the tool call sets where the miss begins. Interleaved thinking, which puts blocks between tool calls, can make a strip invalidate more of the cache.

**"A well-placed breakpoint protects the prefix."** A thinking block can't have `cache_control` and is cached as part of the content before a later breakpoint. A breakpoint on the `tool_result`, or on the new user text, therefore covers content that included a thinking block. Once that block is removed, the cache misses from that point regardless of those breakpoints.

Tools and the system prompt remain cached when a thinking block is dropped.